At most 1,000 distinct entries may appear in a Claude Tag Bundle's write-access list, `repositories`, or in its read-only list, `read_only_repositories`, whenever an update adds an entry. An update that adds a GitHub repository entry and would leave the request or the Bundle over that number is rejected. The Claude API's beta Update Bundle Repositories endpoint reports this case as HTTP 400 with the error code `repository_limit_exceeded`.